**Can I buy Claude Pro on my iPhone, or do I have to go to a computer?**

*I only use the Claude app on my phone. A friend told me I'd need to log in on a desktop browser to get the paid plan. Is that right?*

No computer is needed. The Claude Pro plan can be bought directly inside the Claude app for iOS, and the sign-up is completed as an in-app purchase. The path starts in the app's Settings, where the "Get more Claude" card has an "Upgrade" button. After tapping it, you tap "Get Pro plan" and follow the payment instructions. All of these steps take place in the Claude app for iOS.